Platform support for Claude's Messages API, the direct prompting interface, does not vary from one platform to the next. A single entry, Available for all models, is shared by the Claude API, Amazon Bedrock, Amazon Bedrock (bedrock-runtime), Claude Platform on AWS, Claude Models on Google Cloud (Anthropic managed), Claude Models on Google Cloud (Google managed) and Microsoft Foundry. None of the seven has a separate status or a shorter model list.